Unintended data might be reached when an Agent Skill uses a broad glob pattern, climbs directories with `../`, or names a path beyond its own directory. Enterprise reviewers file these under filesystem access scope. When the Skill instead directs Claude to run bash, perform file operations or use other tools, reviewers examine which operations actually happen, under the indicator called tool calls. The risk tier assessment places both indicators at Medium concern, below the High-rated ones such as code execution.